Is independent-contractor status viable for this engagement? Would restructuring through an agency or vendor remove the risk? What contract terms does the company need to support the classification? A non-lawyer who has not yet reviewed a proposed worker classification with counsel is given these three questions to raise with an attorney. They form the "What to ask the attorney" item in the brief defined by the `worker-classification` skill, in the employment-legal plugin of Anthropic's claude-for-legal GitHub repository.